**Q: My MCP server hasn't been updated for protocol revision 2026-07-28. Will Claude Code refuse to talk to it?**

No. On the v2 client runtime, the only one in Claude Code v2.1.323 or later, Claude Code asks HTTP, stdio, and claude.ai connector servers whether they support Model Context Protocol (MCP) revision 2026-07-28. It uses the revision with servers that support it, and other servers connect with the handshake from before that revision.

This holds outside compatibility mode, which `MCP_SDK_GENERATION=v1` turns on and which puts every server on the earlier handshake. Anthropic can also keep a specific server on the earlier handshake, or off its notification stream, through a feature flag that Claude Code fetches.